One cell is still blank in a buyer's guide that a developer newsletter is preparing on hosted agent services. The author, who tested Anthropic's offering by building a recipe-scaling agent, wonders whether the health-privacy column should read "no" or "depends on which part you use."

It should read "no." Claude Managed Agents, which is in beta, is not eligible for HIPAA, and that status applies to all Managed Agents sub-features. It is also not currently eligible for coverage under a HIPAA Business Associate Agreement (BAA).

The reason is the design. Managed Agents is stateful: sessions run long, resume after pauses, and store conversation history, sandbox state, and outputs server-side. The exception for self-hosted Managed Agents under Legacy ZDR concerns Zero Data Retention, so it belongs in that column of the guide and leaves the HIPAA entry unchanged.